Two constants disappear from the Claude API Ruby SDK in its first version for API version `2026-10-21`, one on the Vertex client and one on the Bedrock client. A search of your Ruby code for `DEFAULT_VERSION` finds the references to take out during the upgrade. Their full names are `Anthropic::BedrockClient::DEFAULT_VERSION` and `Anthropic::VertexClient::DEFAULT_VERSION`.